A participant's hospital stay runs longer than planned because of a reaction during a drug trial. The investigator thinks it belongs in the gravest category, while the sponsor's safety associate is unsure.

Their protocol uses the example definition of a serious adverse event (SAE) from Section 8.3.2 of the NIH/FDA protocol template in the clinical-trial-protocol skill (Anthropic's anthropics/healthcare GitHub repository), taken from the drug regulations, 21 CFR 312.32(a). An adverse event or suspected adverse reaction is "serious" if, in the view of either the investigator or sponsor, it results in death, a life-threatening adverse event, inpatient hospitalization or prolongation of existing hospitalization, a persistent or significant incapacity or substantial disruption of the ability to conduct normal life functions, or a congenital anomaly/birth defect. Prolonged hospitalization is on that list, and the view of either party suffices, so the investigator's judgment makes the event serious.